On Thursday, a build engineer named Osamu notices an unexpected edit in his project and suspects the automated job that ran on Tuesday morning. He wants to see exactly what Claude did in that particular run, not only in the newest one.

Each run of a local scheduled task in Claude Code Desktop starts its own session, and the **History** list links to it. Osamu opens the **Code** tab, clicks **Scheduled** in the sidebar and clicks the task to reach its detail page. He then clicks Tuesday's row in **History**, which opens the session that run started.

Inside a run's session he can see what Claude did, review changes and respond to permission prompts. The same route helps when a run is stuck waiting for approval, since the prompt is answered there. Local scheduled tasks need Claude Desktop 1.1.5368 or later.